**When an MCP tunnel host needs `openssl`**

Every Docker Compose host for Claude Platform MCP tunnels (research preview) has Docker and Docker Compose installed, but some also need `openssl` 1.1.1 or newer. The extra requirement applies when you generate the CA and server certificate yourself, copy the tunnel token out of the Claude Console, and register your CA in the Console by hand. That hands-on route is the manual flow, the one followed when programmatic access is skipped.